Marathon organizers are building a runner's assistant with two jobs. The race-week page always draws on the same course notes, loaded ahead of time. The open chat has to look things up according to whatever a runner types. Both should credit the notes they use.

The Claude Messages API accepts `search_result` blocks, the content blocks for citable retrieved text, by two routes, and each job fits one.

For the open chat, define a custom tool and return `search_result` blocks in its tool result. The content is fetched at runtime, which makes a dynamic RAG (Retrieval-Augmented Generation) application.

For the race-week page, place the blocks directly in a user message as top-level content. That route suits pre-fetched or cached content.

Either way, set `"citations": {"enabled": true}` on each block. The choice applies to the Messages API only: Managed Agents accepts these blocks solely in tool results.